Resumable Messages is supported, in beta, on the `bedrock-mantle` endpoint of Claude in Amazon Bedrock. It joins the other supported highlights for Messages API requests sent to `/anthropic/v1/messages`: prompt caching, thinking, citations, structured outputs, and tool use. Tool use there includes the Bash, Browser use, Computer use, Memory, and Text editor tools. In the Ruby SDK, a basic request to Claude Opus 5.5 looks like this:

```ruby
require "anthropic"

client = Anthropic::BedrockMantleClient.new(aws_region: "us-east-1")

message = client.messages.create(
  model: "anthropic.claude-opus-5-5",
  max_tokens: 1024,
  messages: [{role: "user", content: "Hello, Claude"}]
)
```